`page.Paginate()` returns an `IAsyncEnumerable`, which is why auto-pagination in the Anthropic C# SDK is written with `await foreach`. The method iterates through all results across all pages of a Claude API list and automatically fetches more pages as they are needed. In the example, `parameters` holds the parameters of the list request, and `page` is the first page of message batches:

```csharp
using System;

var page = await client.Messages.Batches.List(parameters);
await foreach (var item in page.Paginate())
{
    Console.WriteLine(item);
}
```